Trying a Claude API feature that is still in beta from Python usually takes two changes to a message request in the Anthropic Python SDK. First, make the call through the client's `beta` property, as in `client.beta.messages.create`, which is how most beta API features are reached. Second, switch on the specific feature by naming its beta header value, such as `context-management-2025-06-27` for context editing, in the `betas` field.